**The organization instructions field allows 3,000 characters, so I figured I should fill it with as much background as possible. More context is better, right?**

Not here. On Claude Team and Enterprise plans, organization instructions, which Owners and Primary Owners set for chat, Claude Cowork, and Claude Code, are included in every message sent by everyone in your organization. Whatever you write travels along with each of those messages, so shorter instructions help keep conversations efficient.

Treat 3,000 characters as the ceiling rather than a target. Aim for direct, specific guidance instead of lengthy explanations. A line like "Respond in formal English. Use active voice. Avoid contractions and emojis." states three rules in a few words, with no surrounding rationale needed.